Why would `terraform init` go looking for `hashicorp/anthropic` when the root configuration clearly names Anthropic's provider? A developer on a veterinary appointment assistant asked this after packaging her Claude agent definitions into a reusable module for each clinic.

The answer lies in the new module, which has no provider source of its own. With the Anthropic Terraform provider, every module that uses the provider's resources or data sources has to declare the source itself. If a module leaves it out, Terraform searches for `hashicorp/anthropic`, and initialization fails. The declaration in the root configuration doesn't cover the module.

She fixes it by giving the clinic module its own `required_providers` block that contains this line:

```hcl
source = "anthropics/anthropic"
```

A module that only reads data sources needs the line as much as one that creates resources.